An engineering manager wants an architecture explorer of the team's own repository for new hires, filled with real components instead of placeholders. For a specific codebase, the code map template in the playground skill of Anthropic's Playground plugin (claude-plugins-official repository) says to pre-populate the map with real data. Nodes should be 15-25 key components with real file paths. Connections should number 20-40 and be based on actual imports or calls. Layers should be logical groupings: UI, API, Business Logic, Data and External. The view presets are "Full System", "Frontend Only", "Backend Only" and "Data Flow". The nodes are then organized in horizontal bands by layer, with consistent spacing.